**Python here. Can I assume `project_name` is always a string when I look up `chan_` IDs with Get Project Usage?**

Don't assume that. Get Project Usage is the right call for `chan_` IDs that appear in beta Usage and Cost Analytics API reports, but `project_name` is `null` for private projects, deleted projects, and projects that have no name. In Python you receive `None`, so handle it before calling string methods.

Other SDKs represent the gap their own way: Ruby gives `nil`, Java gives `Optional.empty()`, and Go gives `""`. The field is `projectName` in Java and PHP and `ProjectName` in C# and Go. You might not be able to match those IDs to names.